**I assumed each tool search is hard-capped at five results. What if more tools than that are relevant?**

Five is a default, not a fixed ceiling. When Claude runs a search with the tool search tool, the Claude API returns the matching tools as `tool_reference` blocks, which point to tools in your catalog. Up to 5 come back by default. Claude can change the number by setting a `limit` in its search input, so the value comes from Claude as part of the search it issues. The API then expands whichever references were returned into full definitions. This applies to tool search on Claude 4.5 and later models.